To retire last quarter's layout rules, a grant-writing tool reads the agent's note, writes a copy in an archive folder and then removes the original. Three calls are doing the work of one.

In a Claude Managed Agents memory store (persistent text files for agents; public beta under the `agent-memory-2026-07-22` header, set by the SDK), moving or renaming a memory is an update. Pass the memory's `mem_...` ID and a new `path` to `memories.update`. No `content` argument is needed. With the Python SDK, where `mem` is the existing memory and `store` is its store:

```python
client.beta.memory_stores.memories.update(
    mem.id,
    memory_store_id=store.id,
    path="/archive/2026_q1_formatting.md",  # rename
)
```

The destination has to be free. If another memory already sits at `/archive/2026_q1_formatting.md`, the call returns `409 memory_path_conflict_error`. An archived store refuses the change as well, because its memories cannot be updated.